An operations lead responsible for a dozen small Model Context Protocol (MCP) servers hears that the protocol settled on a schema version and fears that every tool definition needs rewriting. A typical one looks like this:

```json
{
  "type": "object",
  "properties": { "ticket_id": { "type": "string" } },
  "required": ["ticket_id"]
}
```

SEP-1613, created on 2025-10-06, calls its JSON Schema 2020-12 default technically a clarification, not a breaking change. Existing schemas with no `$schema` field, the keyword that declares a version, default to 2020-12, and basic schemas built from `type`, `properties` and `required` work across versions. The schema above needs no edit. The exception is schemas that assumed draft-07 and use `dependencies` or positional array validation, which may need migration. He searches for those and checks the current MCP specification, because the SEP is a historical record.